A video editor's MacBook is nearly full of raw footage. Partway through a task in Claude Desktop's Claude tab, commands start failing, and a file that Claude had just written looks broken. His studio runs a third-party (3P) deployment.

Claude Desktop v19.28495.1 (2026-12-15) described this risk. The release changed the Claude tab's workspace on macOS and Linux in 3P deployments so that, from the workspace's next update, it could use less disk space. It came with a warning for Macs: keep some space free. If the disk fills up, files just written inside the workspace can be damaged, and commands fail until the app is restarted.

The editor moves footage off the drive to free space, then restarts Claude Desktop so that commands work again. He also checks the files written most recently inside the workspace, since those are the ones that can be damaged.